A hotel chain runs a concierge chatbot on Claude through Amazon Bedrock's Converse API. When a guest's booking is upgraded during a chat, the backend should give Claude new instructions right at that turn. The developer searches for a place to put them in a Converse request and finds only one spot, at the top.

That matches how the API works. Converse takes system instructions through its top-level `system` parameter. Adding system instructions partway through a conversation on Bedrock's `bedrock-runtime` endpoint is done with the other API, InvokeModel.

The concierge bot therefore has a choice. Instructions that sit at the top level can remain in Converse's `system` parameter. For instructions inserted mid-chat, the calls should go through InvokeModel, which offers mid-conversation system messages on select models. Claude Sonnet 5 does not have the feature.